**Q: My support bot answers from our policy pages, and it passes every test I write. I suspect my tests are too easy. What makes a question that really checks it?**

Make the question need information from more than one policy section, and give it a wrinkle, such as an item bought on sale or a return outside the window. That standard comes from the example planning output in the Claude Cookbook recipe "Generate synthetic test data for your prompt template" (August 2024), a Python notebook that sets the model to `claude-sonnet-5-5`. In it, Claude reasons about realistic test inputs before writing them. The stated purpose of such a question is to check whether a policy-grounded bot reads the policies carefully instead of just matching keywords.